An action URL for a user profile is produced by a POST request to /v1/user_profiles/{user_profile_id}/action_urls, a path nested under the profile it belongs to. In the Anthropic Python SDK, the response is typed as `UserProfileActionURL`. The SDK mirrors the nested path with an `action_urls` resource beneath `user_profiles`, so the call to make is `client.user_profiles.action_urls.create`, passing the profile ID and then the request parameters.

```python
# client: SDK client; params: request parameters
result = client.user_profiles.action_urls.create(
    user_profile_id,
    **params,
)  # UserProfileActionURL
```